**Question:** I came across a claude.com guide called "The Founder's Playbook: Building an AI-Native Startup." Is it organized around funding rounds, like seed and Series A?

**Answer:** No. "The Founder's Playbook: Building an AI-Native Startup" is built around the four core stages of the startup journey, which it names as Idea, MVP, Launch, and Scale. MVP stands for minimum viable product. The guide starts from the premise that AI is reshaping how startups are built, and it remaps those four stages to fit what it calls these new realities. It is published among the guides on claude.com and is listed as an 85-minute read.